**When Anthropic has switched off environment updates**

Anthropic can turn off the updating of environments for an organization that uses the Claude API. In that state the organization's existing environments keep working in their current form, but calls to the beta Update Environment method are refused. The refusal uses HTTP 403, unlike the method's other specific errors, which use 400. The error code that identifies this situation is `environment_update_disabled`.